A property manager taps "Allow" on a request to dispatch a plumber, the app gets a 200 and marks the ticket "Dispatched", yet no plumber was booked. The request came from one thread of a dynamic workflow run (a many-thread job) in Claude Managed Agents (beta), and it had waited since morning.

A tool confirmation that arrives too late still returns 200, so the status code is no proof that the tool ran. When the run finishes with a thread, or the run ends, a call from that thread that still waits on the client is void. The server writes no result for it, and it can refuse a later tool result with a 400.

An interrupt differs: afterward the call might still be waiting, so the client should answer it. The app should stop treating the 200 as "Dispatched".